**Q: My Dockerfile for a Python Claude Agent SDK service installs Node.js, because I figured the `claude` CLI that the SDK spawns needs it. Is that still necessary?**

For most installs it isn't. The Python Agent SDK and the TypeScript Agent SDK both bundle a native Claude Code binary for most installs, and the spawned CLI needs no separate Node.js install. Your Python container still needs Python 3.10+. Node.js 18.14+ is the runtime requirement of the TypeScript SDK.

Mind the exception: some installs need a separate native Claude Code install. The install note in the Agent SDK quickstart identifies them, so check whether yours is one of them before relying on the bundled binary.